Infor M3 is a Tier 1 supported connector in the Claude for Manufacturing plugin. It uses the company's own M3 MCP server, one per M3 tenant, and the plugin only reads from it even though the server exposes writes. If an Infor M3 tool call returns an error, the plugin's `known-systems.md` reference instructs Claude to tell the user and fall back to a file export. Infor CloudSuite/LN is not covered by the M3 connector; it is rated Tier 3, using REST APIs via Infor ION.